**How to run `/corporate-legal:tabular-review`**

The `tabular-review` skill in the `corporate-legal` plugin of Anthropic's `anthropics/claude-for-legal` repository builds a review table with one row per document. It can be started in any of these forms:

```
/corporate-legal:tabular-review
/corporate-legal:tabular-review --schema .review-schema.yaml --docs ./vdr/02-Contracts/
/corporate-legal:tabular-review --template ma-diligence
```

Its description also says to use it when a user says things like "tabular review", "review grid", "build a grid", "extract these fields from these contracts", "give me a spreadsheet of" or "batch review", or points at a folder of documents and asks for a comparison.

**Choose where the columns come from.** A schema is the typed list of columns. Pass `--schema <path>` to use an existing schema file instead of building one, which is useful for re-runs and incremental additions. Pass `--template <name>` to start from a template in `references/`; the one currently listed is `ma-diligence`.

**Point at the documents.** The `--docs <path>` option accepts a local folder, a Drive folder ID or a VDR (virtual data room) path. Leaving it out makes the skill ask.

**Pick the format.** The `--output <xlsx|gsheets|csv>` option sets the output format, and the skill asks if it is omitted.

**Size the trial.** The `--sample <n>` option sets how many documents are used to check the schema. The default is 5.

**Collect the files.** The main deliverable is an `.xlsx` file or Google Sheets, and the skill asks the user which. A `.csv`, a `_sources.csv` and a markdown version are always written as well, and the output carries a work-product header.